**Evidence before rules: the presync report, required accounts and internal analysis**

The tres-erp-rule-suggestions skill, from the TRES Finance plugin for Claude Code, has Claude examine an organization's accounting setup before proposing ERP rules. One input is the presync report, an XLSX export with a `Chart of Accounts Summary` sheet and a `raw_data` sheet. Its key columns are `Debit`, `Credit`, `Line Amount Type`, `Chart of Account Name`, `COA Mapping Rule` and `Is Well Configured?`.

The skill reads this report in four ways. Rule gaps come directly from `no_account_matched` errors. How much activity falls to the default, and which rules are active, shows in the `COA Mapping Rule` distribution. Debits and credits per account validate accounting sense. Net balances on clearing accounts flag clearing flows that are imbalanced.

Clearing also appears in the skill's list of required accounts: an ASSET-type clearing account is needed if tags such as SWAP or BRIDGE exist. The rest of the minimum set is a gain account (INCOME or OTHER_INCOME), a loss account (EXPENSE or OTHER_EXPENSE), an EXPENSE-type fee account for gas/network fees, income and expense accounts based on the tags present, and inventory accounts. These last are per asset under by_asset cost basis mode and per wallet under by_wallet mode.

In Step 3, Claude is told to read every file in `data/<org_name>/` and to keep the analysis internal instead of presenting a wall of text. The checklist has six items: verified asset classes, whose exact names must never be invented or guessed; tags grouped by purpose; available accounts grouped by type, with UUIDs; existing rules' coverage, gaps and naming convention; wallets grouped by purpose; and the wallet-to-asset mapping.